"Summarize `/mnt/session/uploads/data.csv`" is the right way to word a prompt about an attached input file in Claude Managed Agents (beta), even though the developer attached it with the shorter value `"/data.csv"`. The platform prefixes that value with `/mnt/session/uploads/` when it mounts the file in the session, so the bare `/data.csv` is not where the file ends up. The field that holds the shorter value is `mount_path`, set on the session's file resource next to `file_id`.